**Turn (Claude Agent SDK)**

A turn in the Claude Agent SDK is one pass through the agent loop. Claude produces output, and if that output includes tool calls, the SDK executes them and the results feed back to Claude automatically. Control does not return to the application's code while this happens. Turns continue, in both the Python and TypeScript SDKs, until Claude produces output with no tool calls.